An exhausted lookback window in Claude prompt caching ends the search for that breakpoint. When none of the 20 positions checked holds a matching entry, checking stops, unless the request contains another explicit `cache_control` breakpoint, in which case it resumes from there. In a 35-block Messages API request, a breakpoint added at block 15 opens a second window at that block, and it finds the entry that an earlier turn wrote at block 15.